**`lifecycle { destroy = false }` for an Anthropic encryption key**

A `removed` block containing `lifecycle { destroy = false }` is how you end Terraform's management of an `anthropic_external_key`, the Anthropic Terraform provider's resource for an encryption key configuration:

```hcl
lifecycle { destroy = false }
```

It is needed because `terraform destroy` deletes the configuration only while no workspace uses the key, and archived workspaces count as users. Attaching the key to a workspace is one-way, so after the first attachment you can't detach it to make the deletion possible.